Two colleagues on a treasury team keep separate lists of the company's crypto wallets, and the lists disagree about what exists and since when it has been tracked. The tres-report-advisor report catalog in the TRES Finance plugin for Claude Code describes the TRES Finance Organization Wallets report as the "Single source of truth for the wallet inventory" and notes that it also shows when each wallet was added to TRES.

They export it under API type `INTERNAL_ACCOUNTS`, in the Reference Reports category, and compare both lists with it. Its one raw_data tab has 11 columns, among them Wallet Name, Wallet Address, Platform(s), Status, Type, Total Fiat Value ($), Added Date, Tags and Is Active.